**Local results for search, smaller pages for fetch**

An agent might need search results suited to a place and also a bound on how much of each retrieved page fills its context. Claude Managed Agents, under the `managed-agents-2026-04-01` beta header, splits these needs between two tools. Localization is configured on the `web_search` entry through an object shaped like the Messages API parameter of the same name, `user_location`. The bound on page content is configured on the `web_fetch` entry as a positive integer, such as 50,000, in `max_content_tokens`. Neither setting applies to the other tool.